**Q: My understanding is that attaching a Claude Tag Bundle at the Slack workspace level covers all the channels, so I don't need one attachment per channel. Is that correct?**

Yes. A Claude Tag Bundle that is attached to a Slack workspace is usable in the workspace itself and in every channel that the workspace contains. The Attach Bundle endpoint in the Claude platform's beta organization API accepts either a channel or a workspace as the place to attach:

```
POST /v1/organizations/claude_tag/bundles/{bundle_id}/targets
```

Choosing the workspace gives every channel in it the use of the Bundle through a single attachment. The workspace must already be set up before you attach to it.